**Fountain's agents and a new fulfillment center**

Fountain's Claude-powered agents were used by one of its major logistics customers to fully staff a new fulfillment center in under 72 hours. Anthropic's case study on Fountain, a frontline workforce management platform, reports this result and says the same job previously took over a week.